`/eval-builder`, the public beta Claude Code command that tests `/code-review` on past pull requests, counts toward your usage in two places: building the test set and running the eval. Before each run, Claude shows the number of reviews and the run's cost limit. Your total can be higher than that limit, so the figure isn't a ceiling on everything you use.